**Q: As I understand the oncall-kit, Claude can suggest alert rules but a person has to put them into our alerting tool. Have I got that right?**

Yes. Anthropic's oncall-kit limits Claude's role in detection to what `templates/routines.md` calls "propose-and-tune only". That covers two kinds of suggestion: starter rules for new services, and coverage gaps and tuning that come out of the post-incident loop.

In both cases humans install the rules into the real alerting tool, PagerDuty or an equivalent. The template describes that tool as the place "where they cannot die silently". This fits the kit's broader design, in which the team's deterministic alerting stays the source of truth and Claude is never in the detection path.